**Signs that a CMEK key is attached to a workspace**

Two signals follow the attachment of a customer-managed encryption key (CMEK) to a Claude Platform workspace. The Claude Console prints **Workspace settings updated.**, and the cloud provider's audit log records Anthropic's calls to the key once it is in effect. You get there by clicking **Save**, checking the box that says you read the CMEK documentation, and clicking **Confirm**. Those clicks come after picking the workspace on the Data retention page and selecting the key under **Encryption key**.